A concurrent Claude API batch may show fewer cache reads than a developer expected from requests that share a prompt prefix. This is consistent with how the two features interact: within concurrent batch processing, prompt cache hits are best-effort and carry no guarantee. The discounts do stack when a hit occurs, since batching takes 50% off cache reads along with all other tokens in the request.